**Can I run two sessions side by side on one machine with the same memory store attached to both? I assumed they'd simply share the folder.**

They won't share it. With Claude Managed Agents (beta) self-hosted workers, two sessions on one filesystem that use the same memory store path collide. The worker that finds the path already taken logs `something already exists at the memory store's path`, and because it cannot mount the store, it fails the work item.

To run both at the same time, you need to isolate the sessions that share the store. Don't try to clear the conflict by deleting the directory while the first session is still running. The worker for that session removes the directory itself when it finishes with the session.